An IT developer at an architecture firm has written a script to catalog the firm's Claude Enterprise plugins, but he has no credential to run it with and isn't sure whom to ask.

His script targets the Plugins API, which needs an Enterprise Admin API key, and that key is created by the organization's primary owner. The owner does it in claude.ai on the API settings page, found as **API** under **Organization settings**, at `https://claude.ai/admin-settings/api-access`.

The developer's next step is to ask the primary owner for a key and name the scope required: `read:plugins` for the catalog's `GET` requests, `write:plugins` if it will later upload or delete plugins, or both. He can then supply the key through the `ANTHROPIC_API_KEY` environment variable when using the SDK, or in the `x-api-key` header on raw HTTP requests.